**Is the RingCentral integration in Claude for Small Business limited to certain RingCentral customers? And does Apollo send outreach without asking me?**

Neither, according to the partner statements on those integrations. The RingCentral statement says an after-hours voicemail or chat message becomes a qualified lead with a reply drafted by morning, and adds, "Every RingCentral customer gets that." It also says a customer's full history is on screen before a renewal call. On Apollo, the statement says an owner describes once who they sell to, and Apollo's GTM (go-to-market) engine inside Claude for Small Business builds a ranked prospect list, drafts outreach for the owner's approval, and keeps the pipeline full, all in one conversation.